**Field guide: how four Claude API features treat the `thinking` field**

The `thinking` field of a Messages request sets whether Claude thinks in thinking blocks. Four features of the Claude API each relate to it in their own way.

**A feature that depends on it: thinking block clearing.** This option lives in `context_management`. On a request where thinking is off, it returns a 400 error. Check the model's default as well as your own setting: Claude Opus 4.8 has thinking off when the field is absent, so clearing needs `{"type": "adaptive"}` alongside it on that model.

**A feature that borrows it: compaction.** Whether you use the `compaction` field or a `compact_20260112` edit, compaction makes a summary call. That call runs with the request's `thinking`, and it stays within the request's `max_tokens`.

**A feature that freezes it: message threads.** With the `thread` field, the thinking configuration is fixed for the thread. Two parts are exempt. One is `display`, which selects the text that thinking blocks hold. The other is `block_binding`, a part of preserved thinking that needs the `thinking-binding-controls-2026-08-01` beta.

**A feature that it only partly reaches: the advisor tool.** When `tools` includes the advisor tool, `thinking` applies to the executor alone and leaves the advisor unconfigured.

| You plan to use | Check first |
| --- | --- |
| Thinking block clearing | Thinking is on for this request |
| Compaction | `max_tokens` leaves room for the summary call and its thinking |
| A message thread | The `thinking` type suits the whole thread |
| The advisor tool | Your setting is meant for the executor |